Lena began a bug fix in a Claude Code on the web session during her commute. At her desk she opens that session in VS Code and expects the extension to move her checkout to the session's branch, as it once did. Her branch stays where it was.

The folder she opened has Claude Code's sandbox turned on, and that is the condition that matters. Since Claude Code 2.1.323, when a Claude Code on the web session is opened in VS Code in a folder where the sandbox is on, the extension no longer switches to the session's branch for the user. The dialog says why.

Lena should read the explanation in that dialog. Because the extension leaves the branch alone in such a folder, switching to the session's branch falls to her.